**Code review question. A PR moves our Claude Managed Agents service from the Claude API to Amazon Bedrock and touches nothing about tool approvals. Should that worry me?**

Yes, for two reasons. Claude Managed Agents on Amazon Bedrock (beta) gives toolsets different default permission policies, the rules that decide whether a tool call needs approval. A call can run with nobody approving it, so check that this is acceptable for your tools. A call can also stop and wait, and your client must handle that by responding to the confirmation request or interrupting the session.

The second case is the likely gap in the PR. On the Claude API, calls from the agent toolset (the built-in tools) don't wait by default, so a client written for it might have no code for waiting calls.